A stale expected answer is a reference answer in an eval case that has gone out of date, for example because a library changed its default in a new version. In an audit of a Claude API eval, the useful way to report one names both the case and the cause: "Case 14's expected answer looks stale - the library changed its default in v3". Worded that way, the finding is actionable, while a general warning about stale labels is not.